The Organization settings page in the Claude Console, at `platform.claude.com/settings/organization`, is where an individual Console account sets up an organization. That step has to come first, since an individual account can't create an Admin API key. A separate restriction applies to the claude.ai Team plan: organizations on it don't have the Admin API available. If the company has a Claude Console organization, though, the Admin API can be used with that Console organization.